IAM policies for Claude Platform on AWS define the permissions that the Anthropic Terraform provider's AWS credentials need when `platform = "aws"`. Holding those permissions is one of two requirements. The other concerns ownership: the credentials must belong to the AWS account given in `aws_account_id`, or the provider stops. Both apply whether the credentials come from the default AWS credential provider chain or from the profile in `aws_profile`.